**Input side and output side of a Python MCP tool, compared**

A tool in an MCP (Model Context Protocol) server accepts parameters and returns a result. The Python quality checklist in the mcp-builder skill, part of Anthropic's anthropics/skills repository, places demands on both ends.

| | Input | Output |
|---|---|---|
| Shape | A Pydantic `BaseModel` with `Field()` definitions | Return types consistent across similar operations |
| Validation | Handled by Pydantic, with no manual validation needed | Outputs properly validated and formatted |
| Docstring | Explicit input types | Explicit output types, plus the complete schema structure for dict or JSON returns |

On the input side, Pydantic is the validation library that all tools must use. Each field carries three things: an explicit type, a description and constraints. A field from the guide shows all three:

```python
param2: Optional[int] = Field(default=None, description="Optional integer parameter with constraints", ge=0, le=1000)
```

On the output side, one requirement reaches across tools, since similar operations should have consistent return types. The checklist also asks that common functionality be extracted into reusable functions, and the guide lists markdown or JSON formatting among the things to share.

The docstring spans both sides, and the checklist expects a comprehensive one on every tool. FastMCP, the MCP Python SDK's high-level framework, generates a tool's description and inputSchema from function signatures and docstrings.

Naming and scope frame all of this. Tools need descriptive names and documentation, the server is named in the `{service}_mcp` format (for example `jira_mcp`), and a focused implementation covers the most important and valuable tools.